**Question cards in the Claude Code VS Code extension: option previews and the Questions row**

Question cards, where Claude asks you to pick among options in the VS Code chat panel, received two additions in Claude Code 2.1.286 (September 30, 2026). Option previews displayed the highlighted choice's mockup or snippet beside or under the options. A Questions row appeared in the conversation after you answered a card, showing each question together with your picks.